`AudioRawData` and `YUVRawDataI420` are the raw data handlers of the Zoom Video SDK for Linux. The first handles raw audio in PCM, and the second handles raw video as YUV data in the I420 format. The Linux API reference in the Zoom plugin for Claude lists two related classes in the same Raw Data Interfaces group: `YUVProcessDataI420`, described as YUV processing data, and `IYUVRawDataI420Converter`, described as the I420 YUV converter.